**The pre-v2.1.309 "command was not started" message**

Claude Code versions before v2.1.309 reported a command blocked by a full disk like this, or with `(EDQUOT)` in place of `(ENOSPC)`:

```text
The command was not started: this computer's disk is full (ENOSPC), so the file that captures command output could not be created. Nothing ran.
```

No directory appears in this form. To find the affected volume, look at the one holding your system temp directory, such as `/tmp`, or the directory set in the `CLAUDE_CODE_TMPDIR` environment variable.